**Staging and mounting as part of your own pipeline**

Say an agent has to read a folder of logs and patch code from GitHub, with its tools running on your machines in a Claude Managed Agents (beta) self-hosted sandbox. Placing the logs where the agent can reach them is your task, and so is mounting the repository. Anthropic manages that mounting only in a cloud environment, the option where it runs the sandbox. The features you go without are the session resources named `file` and `github_repository`.